Claude can plan a slow piece of code around a time limit when it has been told what the limit is. For the code execution tool on the Claude API, each cell had 90 seconds of execution time, and a tool version supported from June 11, 2026 put that number into the tool description so Claude could budget cells that run long. No beta header was involved. That version was `code_execution_20260521`.